**A skills feature lost when you self-host the sandbox**

Teams moving a Claude Managed Agents (beta) agent from an Anthropic-run container to their own worker hosts keep their skills, since those carry over in the switch. One related capability does stop working, though: repository skill discovery. It belongs to the cloud environment, so a self-hosted sandbox goes without it, and an agent that relies on it loses that feature after the move.